The Messages API feature named async tools splits a slow custom tool call into an immediate answer and a later outcome. Your application replies to the call at once, Claude carries on with other work, and the tool's real result goes in when the work is done. The feature is stable on select models, among them Claude Sonnet 5.5 and Claude Fable 5.2. It addresses the case where a long test run would otherwise keep Claude from answering the user or doing anything else until the tests complete.